Authentication is required by most remote MCP (Model Context Protocol) servers to keep access to their resources secure. The process varies with the server implementation, but it commonly involves OAuth, API keys or username/password combinations. While adding a Custom Connector in Claude, follow the prompts that the server provides. They may redirect to a third-party authentication provider or display a form within Claude. Once authentication is complete, Claude establishes a secure connection to the remote server.